**Could someone show me a curl command that makes a service account an admin of a workspace?**

Use the Claude API's Add Workspace To Service Account endpoint with `workspace_role` set to `"workspace_admin"`:

```bash
curl https://api.anthropic.com/v1/organizations/service_accounts/$SERVICE_ACCOUNT_ID/workspaces \
    -H 'Content-Type: application/json' \
    -H 'anthropic-version: 2026-10-21' \
    -H "Authorization: Bearer $ANTHROPIC_API_KEY" \
    -d '{
          "workspace_id": "workspace_id",
          "workspace_role": "workspace_admin"
        }'
```

Set `$SERVICE_ACCOUNT_ID` to the service account's ID and replace the `"workspace_id"` value with the tagged ID of your workspace. Despite the variable name `$ANTHROPIC_API_KEY`, the bearer value has to be an OAuth access token with the `org:admin` scope, obtained from `ant auth login --scope org:admin` or a workload identity federation rule. An Admin API key will not be accepted.